**Standing instructions in Claude's Settings**

A standing instruction is an instruction added in Claude's Settings instead of typed into one conversation. It is the way to have Claude follow a direction in every future chat, such as always answering in table form. After it is added, a new chat should follow it, even when memory has been turned off for that chat before the first message.